# Worked example: a database plugin through plugin-dev's five stages

A developer wants a Claude Code plugin with a slash command, a skill and database access, and uses Anthropic's plugin-dev toolkit, whose development workflow has five stages.

**Design the structure.** She asks which directory structure suits the plugin, and the plugin-structure skill guides the manifest and layout. This is also the first of the three steps in the toolkit's Quick Start, each done by asking.

**Add components.** Commands, agents, skills and hooks come in here, with guidance from all the toolkit's skills. For her slash command, command-development covers the markdown format, the YAML frontmatter fields `description`, `argument-hint` and `allowed-tools`, dynamic arguments, file references, bash execution for context, and organization and namespacing.

Next she says "add a skill to plugin", a trigger for skill-development, which serves new skills and improvements to existing ones and adapts the skill-creator methodology for Claude Code plugins. Studying plugin-dev's own skills as templates, she writes a SKILL.md with YAML frontmatter and a strong trigger description with specific phrases, in imperative/infinitive form and third person. Progressive disclosure (metadata → SKILL.md → resources) puts bundled material in `references/`, `examples/` and `scripts/`.

**Integrate services.** "How do I add an MCP server for database access?" calls on mcp-integration, the skill for Model Context Protocol servers. The Quick Start lists this second, if needed.

**Add automation.** Hooks (event-driven automation) and validation use hook-development and its utility scripts. The Quick Start's third step, also only if needed, suggests "Create a PreToolUse hook that validates file writes".

**Test and validate.** This stage closes the workflow.